**Channel rules in Claude Tag: blocked by read-only mode or not?**

Not blocked. A channel rule applies a Bundle in many channels at once, and read-only mode doesn't cover channel rules. A person who sets one can give Claude a Bundle's access in a channel while the mode is on.

This holds even though the direct route is closed: manually attaching an ordinary Bundle (one that is neither the on-call Bundle nor a channel's own) to a channel is refused. When you work out what Claude can use in a channel, count channel rules alongside direct attachments. Read-only mode is part of the Claude Tag API, which is in beta and available to Claude Enterprise organizations only.